Scheduling an interview, updating it, seeing the interviewers and viewing interview kits are all tasks Claude can perform in Greenhouse. Reading or creating scorecards and their answers falls in the same group. The Claude marketplace lists this group as "Interviews and scorecards", one of the capability areas of the official Greenhouse MCP server, the connector between Claude and a Greenhouse recruiting workspace.